**App updates on macOS and Windows**

The app update check and download in Claude Desktop on 3P involve two proxies on macOS and Windows. The app contacts the update hosts through the app proxy (the pinned `egressProxyUrl` or `egressProxyPacUrl` if set, otherwise the OS settings), while the platform's updater follows the OS proxy settings. Allow the update hosts on both. To keep updates off a direct path, set the OS proxy on the device, or distribute updates yourself with `disableAutoUpdates`.